# Decision guide: contextual embeddings alone, or hybrid with BM25?

The Claude Cookbook's contextual retrieval guide (September 13, 2024) describes two successive upgrades for a RAG (Retrieval Augmented Generation) pipeline that feeds chunks to Claude.

**Is adding context worth the ingestion cost?** Contextual embeddings call Claude once per chunk to write a situating description, which is embedded along with the chunk. In the guide's run over 737 chunks from 9 codebases, prompt caching served about 2.27 million input tokens, or 61.83% of them. Estimated input cost fell 69%, from roughly $9.20 to roughly $2.85; cache read pricing varies by model, so your figures may differ. On 248 queries, Pass@10 (the share of queries whose correct chunk lands in the top 10) moved from about 87% to 92.34%. Pass@5 reached 88.12% and Pass@20 reached 94.29%.

**Do users describe ideas in their own words?** Semantic search over embeddings is the part that captures paraphrases and conceptual similarity.

**Do users type function names, exact terms or specific phrases?** Semantic search can miss these. BM25, a keyword ranking algorithm, catches them, though it does not understand meaning. Combining the two as Contextual BM25 hybrid search lowers retrieval failures beyond what contextual embeddings manage alone.

**How should the two be balanced?** The guide's `retrieve_advanced` function collects 150 top results from each method, combines their rankings through weighted Reciprocal Rank Fusion, and keeps the top k by fused score. Begin with its defaults of 80% semantic and 20% BM25. Both weights are adjustable, so test other splits against your own data to trade semantic understanding against keyword precision.